Three planted bugs in a tiny `calc.py` package, together with a matching test file, make up the `iterate/` sample data in Anthropic's claude-cookbooks repository. Not all the failures are independent: one follows from another, and an agent careful enough to repair the root cause sees the dependent test go green without a separate fix. The exercise teaches a do → observe → fix loop for Claude Managed Agents, takes roughly 2 minutes, and belongs to the notebook `CMA_iterate_fix_failing_tests.py`.